Sometimes a practitioner using Anthropic's privacy-legal plugin (from the claude-for-legal repository) wants to work at practice level only, with no client matter active. That state is recorded in the practice-level CLAUDE.md file by giving the `Active matter:` line the value `none — practice-level context only`. The change is confirmed with the user, and the command that makes it is `/privacy-legal:matter-workspace none`.